A platform engineer named Tomás wants the bottom bar of Claude Code to say in a few words why the prompt cache last missed. His first Python script treated the reason as a single string and printed a bracketed list instead.

The reason arrives as an array. In the JSON that Claude Code v2.1.260 or later sends to a status line script on stdin, `prompt_cache.last_miss_cause` has a `causes` array with one or more cause names. Examples are `tools_changed`, `system_prompt_changed`, `ttl_expired_5m` and `likely_server_side`. A single miss can carry several names, so Tomás joins them:

```python
import json, sys

data = json.load(sys.stdin)
cause = data.get('prompt_cache', {}).get('last_miss_cause') or {}
print(", ".join(cause.get('causes', [])))
```

Those four names are examples, so his script prints whatever names arrive. The `or {}` handles the case in which the object is `null`.